Anthropic's Model Safety Disclosure Program is the channel through which the public reports model safety issues found in Claude. HackerOne hosts the program, so that is where a report is submitted. Anyone who comes across such an issue in Claude is asked to report it there, after reading the program policy. It operates as a disclosure program and pays no monetary rewards.